**Readiness checklist: before an MCP tunnel uses your forward proxy (Claude Enterprise)**

In Claude Enterprise, two parts of the MCP tunnel stack, the setup component and the tunnel client, can reach Anthropic by way of your network's HTTP forward proxy. TLS-intercepting proxies are supported too. This network proxy is a different thing from `mcp-proxy`, the proxy that belongs to the stack itself.

*Timing*

- [ ] New install: handle the forward proxy work first, and start the Helm or Docker Compose setup afterward.
- [ ] Running stack or failed setup: locate the files that you already wrote. Helm users need `values.yaml`. Docker Compose users need `docker-compose.yaml` and `.env`.

*Network items for every install*

- [ ] The address of a forward proxy that permits the stack's connections to Anthropic.
- [ ] A route for the remaining outbound traffic, such as image pulls.
- [ ] An IP allowlist entry for the forward proxy's egress address, if your organization keeps such an allowlist.

*Extra items if you build images for TLS interception*

- [ ] Docker.
- [ ] cosign, version 3 or later.
- [ ] A container registry.
- [ ] A decision on the certificate option.
- [ ] The forward proxy's root certificate authority (CA) certificate, in the copy that your network team holds.

Ask the network team early whether the proxy intercepts TLS, because the answer determines how much work follows. When it doesn't intercept, three tasks remain: set the forward proxy's address, configure the forward proxy, and continue the deployment. The last group of items then doesn't apply.